You.com uses Claude across a variety of use cases on its productivity platform. Anthropic's customer story on the company lists four of them:

- Generating in-depth research reports by analyzing multiple sources
- Automating complex workflows for enterprise customers
- Providing coding assistance and analyzing data visualizations
- Offering customizable AI agents that users can configure for specific tasks